The prompt box in the Claude Code VS Code extension, the input area at the bottom of the chat panel, includes these clickable controls:

- **+** attaches a file.
- **/** opens the command menu, where you run commands, change settings, or switch accounts.
- The model name changes the model and how much it thinks.
- The mode name, such as **Auto**, chooses when Claude asks for permission.
- The arrow sends your prompt.